A university's research computing group has built a private Model Context Protocol (MCP) server for booking lab equipment. The developer wants to write a rollout ticket but doesn't know which steps belong to the claude.ai administrator and which to the operations staff.

With a Claude Enterprise MCP tunnel, which makes a private server usable from claude.ai, the sequence has three steps once Anthropic has granted access:

1. An Owner (a member with the Owner or Primary Owner role) creates the tunnel and its tokens under **Organization settings > Tunnels**.
2. The infrastructure team takes those tokens and runs the tunnel stack inside the university's network. The stack is a few containers started from images that Anthropic publishes.
3. The Owner returns to claude.ai and adds a connector under **Organization settings > Connectors**.

The ticket therefore goes from Owner to operations and back to the Owner.